An interface for Claude Managed Agents can show that the agent has begun thinking, but these events give it no thinking text to display. With the preview enabled, the stream sends a lone `event_start` and no deltas, and the buffered event that ends the preview is likewise empty of thinking content. This progress-only behavior belongs to the `agent.thinking` event type when it is passed in `event_deltas[]`.